"Support PIN" is the label that the Zoom plugin's cobrowse-sdk troubleshooting guide recommends for the PIN shown in a Zoom CoBrowse SDK integration's UI. The guide advises displaying exactly one primary PIN, clearly marked with that label, and keeping provisional or debug PINs away from users. For opening the agent page with a `?pin=...` query string, it prefers freshly generated links and warns against stale bookmarks.